MCP tool definitions take up context, and Claude Desktop on third-party (3P) deployments can save some of it by loading each definition only at the point where Claude needs it. This behavior is called tool search, and administrators control it with the boolean key `toolSearchEnabled` ("Enable tool search"), which exists since version 1.21459.0. Setting it changes nothing in two cases: connections to the Claude API, and connections to Vertex AI, Bedrock or Bedrock Mantle that have no base URL.